Two teachers at the same school use Claude for lesson planning. One can open a connected tool in full beside her chat; the other looks for the same option and finds nothing. He wonders whether he needs a more expensive plan.

His plan is not what limits it. According to Anthropic's changelog, the update that lets interactive connectors open the whole tool in Claude was rolling out on all plans, on the web and in the Claude desktop app. It arrived as part of the new Claude that brings chat and Cowork together, so a user sees it once their account has the new Claude.

He can check two things: whether his account has the new Claude yet, and whether the connector he uses supports opening the whole tool, since the feature works only where it does.